Anthropic's clinical-trial-protocol skill, part of the anthropics/healthcare repository, closes its lost-to-follow-up (LTFU) guidance with a short "Do Not" list holding two warnings. The first is not to consider a participant withdrawn without documented contact attempts. The second is not to replace LTFU participants, with one exception: replacement is allowed when the protocol specifies it. An LTFU participant is one who misses scheduled visits and cannot be contacted despite documented attempts.